A business lead setting up Anthropic's corporate-legal plugin reads that, as a non-lawyer, he will get research for attorney review and pauses before steps like signing. He suspects this is boilerplate meant to cover the vendor.

The plugin's cold-start-interview skill anticipates that reading and states, "This isn't a disclaimer." It describes the handling as the plugin knowing the difference between two things. One is what the plugin is good at: research, organization and structure. The other is licensed legal judgment about the user's specific situation, which the skill says a tool can't give.

The skill also gives a cost argument: "A few hours of a lawyer's time at the right moment is usually cheaper than the mistake." For the business lead, all features remain usable, and the pauses come at steps with legal consequences.